A chess club's tournament app keeps its assistant in two pieces: `prompt.txt` for the instructions and a settings file for everything else. A small script glues them into one request, and the two pieces keep drifting apart.

With the `ant apply` CLI command (version 1.30.0 or later), one Markdown file defines a Claude API agent. The frontmatter, which is the block between the `---` lines, holds configuration fields such as `name`, `model`, `tools`, `skills` and `multiagent`. The body below it is the system prompt.

```markdown
---
name: Tournament helper
model: claude-opus-5-6
---

You answer players' questions about rounds and pairings.
```

Saved as `agents/tournament-helper.md`, the file needs nothing more to identify its kind, because `ant apply` infers from the `agents/` directory in the path that it describes an agent.

```bash
ant apply agents/tournament-helper.md
```